Fatima's platform team wrote a hook that vets Claude's actions by calling a small server shipped inside a plugin and running on each developer's machine. Her organization also turns off local MCP (Model Context Protocol) servers in Claude Desktop. She wanted to know whether those two things could collide.

They could, starting with Claude Desktop v18.57950.1 (2026-12-08). That release changed plugins in Code sessions: where an organization turns off local MCP servers, most plugins' local servers don't start, and the session says so. A hook that checks actions through such a server would be relying on something that isn't running. The release note told people to change any such hook before updating. Fatima's task was to find the hooks that check actions through a plugin's local server and change them ahead of the rollout.